**Environment (Claude Code self-hosting)**

An environment is a named group of your runners. You manage it on the **Cloud environments** page in claude.ai admin settings. The runners it groups are handled differently: they are processes that you start and manage on your own infrastructure, and they execute Claude Code cloud sessions. Routing works at the level of the environment, so a session is sent to an environment and never addressed to an individual runner. Self-hosted environments are in public beta on Team and Enterprise plans and are off by default.